**I build software for teachers. Am I right that Anthropic publishes its teaching skills for developers like me?**

Yes. Anthropic said on August 28, 2026 that, through its Beneficial Deployments mission, it continues to publish teaching skills as public goods for the community of developers building for teachers. Anthropic describes Claude for Teachers, its offering for U.S. K-12 educators, schools and districts, as part of its broader efforts in education. Those efforts, in Anthropic's description, focus on supporting teachers and improving learning outcomes for students.